Shallow answers from Claude with thinking in use call for two remedies in a set order. The first is a higher effort level, which governs the tokens Claude spends on a response and the frequency and depth of its reasoning. The second is steering the thinking through the prompt. The initial Claude API prompt should leave out "think step by step", since the thinking feature covers that job already.